The Messages API is the single API listed for Anthropic SDK middleware on these platforms:

- Amazon Bedrock
- Amazon Bedrock (bedrock-runtime)
- Claude Models on Google Cloud (Google managed)
- Microsoft Foundry

Its status on each is Available, and all models are covered. Middleware is the SDK hook that lets your code inspect or replace a request on the way out and a response on the way back. Managed Agents has no middleware entry for these four platforms.